**Choosing a DM Policy for the Claude Code Telegram Plugin**

Anyone who discovers a Telegram bot's username can message it. For the Telegram plugin for Claude Code (published in anthropics/claude-plugins-official), that means an ungated bot would pass strangers' text directly into the assistant session. The `dmPolicy` setting determines how direct messages from senders missing from the allowlist are handled, and it has three values.

**Choose `pairing` to let new people ask for access.** This is the default. The bot drops the message and replies with a pairing code that the owner can approve. Pairing also captures the sender's numeric user ID automatically.

**Choose `allowlist` if the username is guessable and pairing replies would attract spam.** Messages from unlisted senders are dropped silently, with no reply.

```
/telegram:access policy allowlist
```

Users can be added and removed directly by ID:

```
/telegram:access allow 412587349
/telegram:access remove 412587349
```

The allowlist holds numeric IDs, which are permanent, while Telegram usernames are optional and can change. To look up an ID by hand, ask the person to message @userinfobot, which replies with their ID, or forward any of their messages to @userinfobot.

**Choose `disabled` to stop all traffic.** This value reaches further than the other two: it drops everything, including messages from allowlisted users and from groups.